**Somewhere else** is the option to click if the Claude Console's **Create key** dialog first offers other ways to connect. It is one step in how a person with the organization user role creates a Developer API key: open the API keys page, click **Create key**, click **Somewhere else** if needed, and set **Scope** to a workspace. That workspace must be one where the person is a Workspace Developer, Workspace Limited Developer, or Workspace Admin.